To trace an Open Cybersecurity Schema Framework (OCSF) 1.6.0 event back to the Anthropic Compliance API Security posture activity it came from, read `metadata.uid`, which holds the activity's `id` verbatim. The kind of activity appears in `metadata.event_code`, taken from `type`. The organization shows up twice: `metadata.tenant_uid` carries `organization_uuid`, and `unmapped.organization_id` carries `organization_id`. All four values are transferred without alteration on every Security posture event.